With an item ID pasted from a teammate's message, Wen wants her Go script to pull the matching record from `/v1/compliance/review/items` on the Claude API. Her plan is to list everything and filter by ID, but no list method appears.

Compliance review items are fetched one at a time in the Anthropic Go SDK (anthropic-sdk-go). The only method is the beta `client.Beta.Compliance.Review.Items.Get`, which calls GET /v1/compliance/review/items/{item_id}. It takes a context, the item ID as a string and an `anthropic.BetaComplianceReviewItemGetParams` value, and it returns `*anthropic.BetaComplianceReviewItem` and an error. Wen already holds the ID, so one direct call is enough.

```go
// client is an existing SDK client
item, err := client.Beta.Compliance.Review.Items.Get(ctx, itemID, anthropic.BetaComplianceReviewItemGetParams{})
if err != nil {
	return err
}
```